`claude --version` prints the installed version of Claude Code. The command is identical in Bash, Zsh, and PowerShell:

```bash
claude --version
```

Under the HIPAA configuration, an organization setting on Claude Enterprise plans, a supported installation prints `2.1.285 (Claude Code)` or a higher number. Anthropic raises the minimum over time, so a later requirement can be higher than 2.1.285. The command reports the Claude Code version, and Claude Desktop has its own minimum under the configuration, v2.19675.0.